# Questions an engineering manager asks before approving JSON outputs

A team proposes adding JSON outputs to its Claude API requests on `claude-opus-5-6`. JSON outputs are one of the two structured outputs features: the request carries a schema in `output_config.format`, and Claude answers with JSON that follows it.

**Do we have to learn a new schema language?**
No. Structured outputs accept standard JSON Schema. Support is bounded, though, by a set of JSON Schema limitations and by complexity limits, so an existing schema needs to be compared against both.

**Our messages are unchanged. Why would input tokens go up?**
Claude automatically gets an extra system prompt describing the output format. The increase in the input token count is slight, and those tokens are charged the way any system prompt's tokens are.

**Will responses be slower?**
They can be when the schema is large. The API compiles the JSON output schema before Claude starts running, and that step can add latency.

**If the reply doesn't fit the schema, is the request free?**
Not necessarily. Claude failing to match the schema is rare, but such a request might still be billed. On models later than Claude 5.5, a stop reason can indicate that a mismatch happened.

**We rely on prompt caching for long conversations. Does anything change?**
One thing does. Any change to `output_config.format` invalidates the prompt cache for that conversation thread. A thread that swaps its schema partway through, for example to add a field at the tenth turn, loses its prompt cache at that point.